Screening an inbound private-equity deal, received as a teaser or a CIM (confidential information memorandum), has its own slash command in Anthropic's anthropics/financial-services repository on GitHub. That repository bundles skills, slash commands and data connectors into vertical plugins, one set per financial-services vertical, and the deal-screening command belongs to the private-equity one. The command is named `screen-deal`, and its definition sits at this path:

```
plugins/vertical-plugins/private-equity/commands/screen-deal.md
```